**Q: Return created. What does the agent tell the customer?**

Two things: the RMA id and the label link. That instruction closes the `returns` skill in the `single_loop/` version of the Tamberwick Home support desk example, found in Anthropic's anthropics/single-agent-loop-kit repository. The exact wording is "Once the return exists, give the customer the RMA id and the label link." Timing matters here, since the step applies only after a return has actually been created. Returns are started with the `start_return` tool, which refuses orders that do not qualify under the made-up company's policy. For a refused order no return exists, and the skill's policy list is there to help the agent explain that outcome.